**Q: My holdings are in a pandas DataFrame and my sector weights are in a dict. How do I get them to Claude's Excel skill?**

Interpolate them into the prompt text with an f-string, as the Claude Cookbook's financial Skills notebook does in Python. Render tabular data with pandas `to_string()` and dictionaries with `json.dumps`:

```python
portfolio_excel_prompt = f"""
Section 1 - Holdings (top of sheet):
{portfolio_df[["ticker", "name", "shares", "current_price", "market_value", "unrealized_gain", "allocation_percent"]].head(10).to_string()}

Section 1 - Sector Allocation:
{json.dumps(sector_allocation, indent=2)}
"""
```

This excerpt selects the needed columns of the `portfolio_df` DataFrame and keeps the first 10 rows with `.head(10)`. The `sector_allocation` dictionary goes in as indented JSON. The finished prompt is then sent with the skills list `[{"type": "anthropic", "skill_id": "xlsx", "version": "latest"}]`.